A fitness-coaching backend has a Java service and a Go service, each using the tool runner, the beta SDK helper that executes Claude's tool calls. To see what is going over the wire, the developer has been adding print statements around every request.

For the Java service, an environment variable does this job. The Python, TypeScript and Java SDKs read `ANTHROPIC_LOG` to switch on SDK logging, which covers request and response detail:

```bash
# Log at info level
export ANTHROPIC_LOG=info

# Log at debug level for more verbose output
export ANTHROPIC_LOG=debug
```

The Go service gains nothing from the setting, because the Go, Ruby, C# and PHP SDKs don't read the variable. Tool failures are a separate matter as well. Only the Python SDK logs a failed tool, so both of these services need to catch and log exceptions inside their tool functions.